Files created by a Claude application during an eval need both a location on disk and a link to the moment they were made. Under the claude-api skill's build-eval conventions, the location is inside the variant directory (`baseline` or `v<N>`), and the path is recorded relative to the flow root that contains those directories. The link is made on the trace turn that produced the file, not on the `results.jsonl` row used for inputs, through that turn's `attachments` field:

```json
{"role":"assistant","content":"...","attachments":[{"kind":"html","ref":"baseline/out/case_3.html"}]}
```